**I'm new to plugins. What does the slideworks-deck skill do, and when is it supposed to be used?**

`slideworks-deck` is the skill included in the Slideworks plugin in the Claude marketplace. According to its description, it builds "consulting-grade PowerPoint slides and decks with the Slideworks connector." The connector is the plugin's other component, and it connects to `mcp.slideworks.io`. In the description's account, the connector does the layout work: it picks curated layouts on the Slideworks master and renders them. As for timing, the description says to use the skill whenever the user asks for a deck, so a request for a deck is a stated trigger for `slideworks-deck`.